**Is it true that Claude Enterprise pricing is still usage-based now that chat and Cowork are merged? And are the newer models any cheaper?**

That's correct: Claude Enterprise pricing stays usage-based with the unified Claude experience. As for cost, Anthropic said in October 2026 that its newest models are more efficient than their predecessors. Billed through usage, Claude Opus 5.5 costs 40% less to run than Claude Opus 5 on typical workloads, and Claude Sonnet 5.5 costs up to 30% less than Claude Sonnet 5 for most work. Both figures are Anthropic's and come with conditions. The Opus number applies to typical workloads, while the Sonnet number is an upper bound ("up to") that applies to most work.